A Rust application sometimes needs both Claude's reply as it is produced and the complete message at the end. The Anthropic Rust SDK (in beta) covers the first need with `client.messages().create_stream(params)`, which delivers events on arrival. For the second, place `.accumulate()` between that call and `.await`, then await `stream.final_message()` to receive the assembled message.

```rust
let mut stream = client.messages().create_stream(params).accumulate().await?;
while let Some(event) = stream.try_next().await? {
    if let Some(text) = event.text_delta() {
        print!("{text}");
    }
}
let message = stream.final_message().await?;
```